At a copper mine's planning office, the self-test for the link between Claude and the drill-log server stops with a network failure. The developer has to decide what to ask the network administrators for.

With a Claude Enterprise MCP tunnel, the failing check in the tunnel client's `doctor` command (its built-in diagnostic) decides the request. A DNS or TCP failure means comparing the firewall rules with the outbound connections that the tunnel stack needs.

A TLS failure needs one question first: does a forward proxy intercept TLS on this network? If one does, apply the fix for the error `certificate signed by unknown authority`. If none does, check the firewall, just as for DNS and TCP. So the firewall is the suspect in all three cases, apart from TLS interception by a forward proxy.